**`/workspace/frontend` and `/workspace/backend` mount paths**

`/workspace/frontend` and `/workspace/backend` are the `mount_path` values in a two-repository setup for Claude Managed Agents (beta). They receive clones of `https://github.com/org/frontend` and `https://github.com/org/backend` respectively. Each entry in this Python list sets its own `authorization_token`, the GitHub token used to clone and push:

```python
resources = [
    {
        "type": "github_repository",
        "url": "https://github.com/org/frontend",
        "mount_path": "/workspace/frontend",
        "authorization_token": "ghp_your_github_token",
    },
    {
        "type": "github_repository",
        "url": "https://github.com/org/backend",
        "mount_path": "/workspace/backend",
        "authorization_token": "ghp_your_github_token",
    },
]
```